The `modelcontextprotocol` GitHub organization controls who can open pull requests on the Model Context Protocol (MCP) specification repository: only its members can. A Governance Working Group Member who is outside the organization prepares governance doc changes in a fork or in a repository owned by the working group. An organization member who belongs to the group then creates the pull request and credits the author by name.